**Style variables for MCP Apps in Claude**

Style variables are CSS custom properties that the host client passes to an MCP App automatically. An MCP App is an interactive interface that appears within Claude's conversational flow. The variables are grouped into token families: color tokens and typography tokens, plus radius tokens, border width tokens, and shadow tokens. A developer references these properties in the app's CSS so that the interface feels native to Claude. Examples from the last three families are `border-radius-md` (`8px`), `border-width-regular` (`0.5px`), and `shadow-hairline`.